Tidying up after a day of firmware work on Linux, Osei notices several empty files in his project that are marked read-only. Claude Code's last command finished hours ago, and he wants to know how to clear them properly.

These are sandbox mask files: 0-byte read-only placeholders that can appear on Linux and WSL2 at denied paths where no file existed yet, while a command runs under Bash sandboxing, the feature that puts Claude's shell commands in a sandbox. Leftover ones matter, because creating a file or folder with the same name can fail until they're deleted.

When placeholders remain after the command ends, the first step is to go to the folder where the session started and run:

```bash
claude doctor
```

After that, Osei removes the leftover mask files.